`option.WithJSONSet(path, value)` takes two arguments in the Anthropic Go SDK. The first is a path written in sjson syntax, such as `"some.json.path"`, that says where in the JSON request body to write. The second is the value to place there, which can be an object such as a Go map. The option exists for adding an undocumented field to the body of a Claude API request.

```go
// params is an anthropic.MessageNewParams value
client.Messages.New(context.TODO(), params,
	option.WithJSONSet("some.json.path", map[string]string{"my": "object"}),
)
```